A Google identity token used for Workload Identity Federation (WIF) to the Claude API decodes to a payload of claims, the named values that describe the token and the Google service account behind it. Requested with the email included, it holds `iss` (`https://accounts.google.com`), `aud` (`https://api.anthropic.com`), `sub`, `azp`, `email`, `email_verified`, and `exp`:

```json
{
  "iss": "https://accounts.google.com",
  "aud": "https://api.anthropic.com",
  "sub": "104892...",
  "azp": "104892...",
  "email": "inference-worker@my-project.iam.gserviceaccount.com",
  "email_verified": true,
  "exp": 1775527120
}
```